**`inferenceIdpOidc` and `inferenceIdpAuthFlow` (Claude Desktop)**

`inferenceIdpOidc` (an object describing an OpenID Connect identity provider) and `inferenceIdpAuthFlow` (an enum for the sign-in flow, `browser` or `broker`) are MDM keys, the names used for plist or registry deployment. Claude Desktop v2.7032.0 (2026-09-22) added both. In JSON configuration, delivered as a local file or through bootstrap remote configuration, they map to `inference.credential.oidc` and `inference.credential.authFlow`. The shape at that release was:

```json
{
  "inference": {
    "credential": {
      "authFlow": "<browser|broker>",
      "oidc": {
        "clientId": "<string>",
        "issuer": "<string>",
        "authorizationUrl": "<string>",
        "tokenUrl": "<string>",
        "bearerTokenType": "<id_token|access_token>",
        "scopes": "<string>",
        "appendOfflineAccess": "<boolean>",
        "resource": "<string>",
        "redirectPort": "<integer>",
        "redirectHost": "<127.0.0.1|localhost>",
        "additionalRedirectReferrerHosts": "<string>"
      }
    }
  }
}
```